**Q: Can I change the port, the model or the bind address in the Chat SDK × Claude Managed Agents quickstart without editing code?**

All three are optional `.env` settings in `managed-agents/chat-sdk` of anthropics/claude-quickstarts. `PORT` sets where the server listens, defaults to `3000`, and serves the chat UI as well. `QUICKSTART_MODEL` overrides the agent's model, and it is applied by `npm run setup` and `npm run update-agent`. `HOST` is the bind address, `127.0.0.1` by default. That one comes with a condition that does involve code: set it to `0.0.0.0` only after replacing the demo `getUser` function, which trusts every caller.